Last week Wei left a dozen notes on a teammate's pull request. Today the teammate wrote "all fixed, please look again." Wei has been burned before by threads closed without a real change, and he wants to confirm the feedback was handled before spending an afternoon on a second pass.

The `comment-resolution-checker` agent is made for this moment. It is one of four agents in the DataHub Skills plugin, a DataHub development and interaction toolkit in the Claude marketplace. The agent verifies whether a PR (pull request) author has genuinely addressed previous review comments, and its place is before re-review. It does this by fetching the review comments and classifying them by type. Wei would use it between receiving his teammate's message and beginning his own second review.